Configuring compliance and processing patient data are separate activities, and one Anthropic interface supports only the first. Its settings let an eligible organization enable HIPAA readiness for the Claude API. Any protected health information (PHI) processed through that interface, however, falls outside the coverage, because usage through it is excluded from HIPAA readiness. The interface in question is the Claude Console.